Ahmed covers bank stocks, whose prices he watches closely on days when interest-rate decisions and inflation figures come out. He wants those economy-wide dates on the same schedule as his company events.

The catalyst-calendar skill, in the equity-research plugin of Anthropic's anthropics/financial-services repository, handles them as macro events. It tracks four kinds: Fed meetings (FOMC dates, when the Federal Reserve's policy committee meets); jobs report, CPI (consumer price index) and GDP (gross domestic product) releases; central bank decisions such as those of the ECB (European Central Bank) and BOJ (Bank of Japan); and geopolitical events with market impact. Whether to include macro events is one of the questions settled in the skill's first step, when the scope of the calendar is defined, so Ahmed should say at the start that he wants them.